To tell whether a contract was measured against the organization's own negotiation playbook or against general commercial standards, a user of Anthropic's Legal Productivity Plugin can check one line of the output:

```
**Review Basis**: [Playbook / Generic Standards]
```

Four other fields sit above it: the contract's name or identifier, the party names and roles, the side the user is on (vendor, customer, etc.), and a deadline when the user gave one. Together these five fields make up the Contract Review Summary that opens the output of the `/review-contract` skill.